Teams that redesign their architecture while changing languages cannot test their migration rules by comparing two translations, because the differences would reflect the redesign and not the rules. For that reason, one prompt in Anthropic's Claude Code Migration Kit is restricted to structure-preserving work (same architecture, same data structures, new language). That prompt is `prompts/03-stress-test.md`, "Stress-test the rules", whose comparison of translations is called the bakeoff.